Ignoring an existing browser session can leave your server with two identities when someone adds your connector and signs up with Claude (beta): the account from the old session and a different person returned by the Claude sign-in. Picking the account to continue with is up to you. Whichever you pick, the person has to be logged in to it, and the permission screen has to show it. The previously logged-in account must not receive the new sign-in's `sub`.